**The Message Batches API in the Anthropic C# SDK**

A message batch is a group of message requests submitted together, whose results are collected after processing ends. In the Anthropic C# SDK, batches are handled through `client.Messages.Batches`, where `client` is an `AnthropicClient`. Three methods on that object cover the life of a batch from submission to output. `Create` submits the requests, `Retrieve` fetches the current state of a batch by its ID, and `ResultsStreaming` returns the outcome of each request.

A program that works with batches brings in three SDK namespaces and constructs the client with a target-typed `new()`:

```csharp
using Anthropic;
using Anthropic.Models.Messages;
using Anthropic.Models.Messages.Batches;

AnthropicClient client = new();
```

Submission takes a `BatchCreateParams` object. Its `Requests` property is the collection of individual requests that make up the batch:

```csharp
var batch = await client.Messages.Batches.Create(new BatchCreateParams
{
    Requests =
    [
        new()
        {
            CustomID = "req-1",
            Params = new()
            {
                Model = "claude-opus-5-6",
                MaxTokens = 1024,
                Messages = [new UserMessageParam { Content = "Hello" }],
            },
        },
    ],
});
```

Every entry has two parts. `CustomID` is a string the developer chooses to label the request, here "req-1". `Params` carries what the model needs to produce a message, which in this example is the model name `claude-opus-5-6`, a `MaxTokens` value of 1024 and one user message. The call is awaited, and the returned `batch` object has an `ID`, which is the argument later passed to `Retrieve` and `ResultsStreaming`.